**Staged-sounding background audio in Seedance videos**

Background audio that feels scripted can result from spelling out every sound a scene should keep. Given a list like "street noise, café chatter, dish clatter, espresso machine, footsteps", Seedance 2.0's reference-to-video mode (R2V) follows it as though it were a script, even though the model would generate natural ambience unprompted. That observation belongs to the QuickDesign skill in the anthropics/claude-plugins-community repository. Its guidance is therefore to name no ambient sounds and to add nothing to the two short lines that suppress music and subtitles, "No music score. No subtitles or on-screen text."